**`ant` CLI on Windows**

The `ant` CLI, which includes a prebuilt worker for Claude Managed Agents self-hosted sandboxes (beta), can be installed on Windows inside Windows Subsystem for Linux (WSL). Use the curl install command there:

```bash
curl -fsSL https://platform.claude.com/install/ant.sh | sh
```

If you sign in with the CLI inside WSL, run your code inside WSL as well, so that the code finds your sign-in.